An inclusion proof response from the Access Transparency transparency log (beta, Compliance API) can contain a checkpoint other than the one you currently hold. A checkpoint is the signed statement of the log's tree size and root hash, and this one is untrusted on arrival. Check its origin line first, then its signatures. Next, connect it to your existing history with a consistency proof, the same append-only check used for the latest checkpoint. Only after those checks may you verify any event against it.